A junior contracts manager at a software reseller finds a liability term she cannot accept on her own authority. She is unsure whose sign-off it needs, and she also has to write a clear request to that person.

The escalation-flagger component of the Commercial Legal plugin for Claude does both things. It routes a contract issue to the right approver and drafts the ask, meaning the request for a decision. The routing follows the escalation matrix, the team's mapping of issues to approvers, which is kept in this file:

```
~/.claude/plugins/config/claude-for-legal/commercial-legal/CLAUDE.md
```

Since the approver is chosen according to that matrix, the result reflects what the file says. Should a contact need updating, the plugin's customize component can adjust escalation contacts in the practice profile.